If five users and two Claude Tag agents will be active at the same moment, a Claude Code self-hosted environment (public beta, Team and Enterprise plans) needs at least seven runner replicas. Runners are the processes you deploy in your own network to execute cloud sessions, and the one-owner-per-runner lock stops a runner from being shared across owners. Parallelism among the sessions of one owner is a separate setting, `--capacity`, and it has no effect across owners.